**Matching an agent's tools to SDK compaction**

A Claude agent that reads files, queries databases or calls APIs through client-side tools, like a support agent processing tickets through a customer service API, is a good candidate for having its history summarized automatically. An agent relying on server-side web search tools or server-side extended thinking is a poor candidate. This split comes from the November 2025 Claude Cookbook and applies to SDK automatic context compaction, which the Anthropic Python SDK offers through `tool_runner` and `compaction_control`.